"Which port should we open, and to where?" the network team at a bus-timetable company asks. The developer is arranging alert emails from self-hosted Claude Managed Agents and needs a precise answer.

The Managed Agents server must reach the SMTP server, the machine that sends its mail, directly on port 587. Setting `mail.port` selects another port, but the server connects only with STARTTLS, which upgrades a connection to an encrypted one, and it doesn't start if the port is `465`.

An open route isn't enough. The SMTP server has to offer STARTTLS with a certificate that the Managed Agents server trusts, and that certificate must match the value of `mail.host`. If the company's own certificate authority issued it, the developer adds that authority to the server's trust and then restarts the server.